The stage manager's tool at a regional theater already asks Claude for Word files by naming a package `docx`. Its developer has now uploaded the company's cue-sheet conventions and, by analogy, is about to write `cue-sheets` as the identifier.

The analogy fails, because the two kinds of Agent Skill are identified differently. Agent Skills are folders of instructions, scripts, and resources, listed in the `container` parameter of a Messages API request. For Anthropic's pre-built Skills, `skill_id` is a short name: `pptx`, `xlsx`, `docx`, or `pdf`. A custom Skill instead has a generated ID that looks like `skill_01AbCdEfGhIjKlMnOpQrStUv`, and that generated value is what the request needs. A Python entry for the theater's Skill, with a placeholder ID:

```python
{"type": "custom", "skill_id": "skill_01AbCdEfGhIjKlMnOpQrStUv"}
```

The code execution tool must still be present in `tools` for the Skill to run.